A genealogy service has Claude transcribe parish records in a desktop viewer and wants it to save notes to files as well. The Python developer extends the Messages API request:

```python
tools=[
    {"type": "computer_toolset_20260801"},
    {"type": "text_editor_20250728", "name": "str_replace_based_edit_tool"},
    {"type": "bash_20250124", "name": "bash"},
]
```

Jobs now end as soon as Claude asks only to write a file. The cause is Anthropic's sample agent loop for the computer use tool, which assumes that `tools` holds the computer use toolset alone. Its helper answers only computer use member calls, and the loop reads a turn without answered calls as finished:

```python
tool_results = process_tool_calls(response)
if not tool_results:
    return messages
```

The fix is to dispatch the bash and text editor `tool_use` blocks in the same pass as the computer calls, so that their results join the same user message. Computer calls are recognizable by `"toolset_name": "computer"`.